**Change-versus-deletion conflicts in `read_write` stores**

A change-versus-deletion conflict occurs when a memory is edited on one side and removed on the other between two syncs. For a `read_write` memory store in a Claude Managed Agents self-hosted sandbox (beta), the worker keeps the edited content in both directions. When the agent deleted the file and the store's copy changed, the file is restored from the store. When the store's copy was deleted and the agent changed the file, the memory is created again from that file. The deletion is the side that gets discarded.